**I wrote a `PreToolUse` hook that doubles backslashes for Claude Code on Windows. Should I keep it?**

Remove it. Such a hook hasn't been needed since Claude Code 2.1.340, and it can make `rm` delete the wrong files. Starting with 2.1.341, Bash on Windows refuses most commands whose backslashes a `PreToolUse` hook doubled, so keeping it will also block work.

Version 2.1.341 brought another Windows change you may notice. Bash commands ask before they write, move or delete shortcuts (`.lnk`) and system files.